Beyond built-in values such as `"dark"` and `"light"`, the Claude Code `theme` setting accepts two forms that start with `custom:`. A value shaped like `"custom:<slug>"` or `"custom:<plugin-name>:<slug>"` selects a custom color theme, which comes from the `~/.claude/themes/` directory or from a plugin. Replace the bracketed placeholders with the real slug and plugin name. The key is valid in any settings file.

```json
{
  "theme": "custom:<slug>"
}
```